Newly hired as a backend engineer, a developer faces two tasks. She must understand how the parts of an unfamiliar repository relate and how data moves among them, and she wants to go through her first pull request one line at a time.

Two templates in the Playground plugin, listed in the Claude marketplace, address these tasks. The plugin generates interactive single-file HTML explorers called playgrounds. Code Map is the template for visualizing codebase relationships and data flow, so it suits her study of the repository. Diff Review is the template for line-by-line code review, so it suits the pull request.

She invokes the skill with `/playground` followed by what she wants to explore. For the review, the plugin's listing supplies an example prompt:

```
/playground create a diff review tool for my PR changes
```